**Q: I deploy a managed `autoMode.environment` list with only our own entries. Do the built-in entries survive in Claude Desktop and in our Agent SDK apps?**

No, not unless the list includes `"$defaults"`. Claude Code 2.1.326 (November 16, 2026) changed a managed `autoMode.environment` list without `"$defaults"` to replace every built-in entry in Claude Desktop and Agent SDK apps too. A list holding only your custom entries therefore drops all of the built-in ones there.

Administrators have two ways to handle it. One is to add `"$defaults"` to the list next to your own entries. The other is to copy the built-in sensitive-target entries into your list.